`display_name` is the label field of an Agent Skill in the Claude Skills API when requests are sent without the `skills-2025-10-02` beta header. It holds up to 255 characters and does not have to be unique. If you omit it, it is derived from the `name` in the Skill's `SKILL.md` file. It replaces the beta's `display_title`, which is capped at 64 characters and must be unique per workspace.